Claude for M365 renews several stored credentials automatically. Short-lived AWS credentials, kept with the user's Entra ID token and sign-in name, belong to an Amazon Bedrock sign-in. A short-lived Entra ID access token for whichever resource the add-in manifest's Entra scope names belongs to a Foundry sign-in through Microsoft Entra ID. A short-lived Entra ID token for the organization's gateway or Foundry resource, with Microsoft's sign-in library holding that sign-in's tokens in memory alone, belongs to a Microsoft sign-in managed from the Enterprise Admin Console.